Where does the application send its requests? That question settles how Go code recovers from a policy decline by Claude Fable 5.2 (`claude-fable-5-2`).

- On the Claude API or Claude Models on Google Cloud (Anthropic managed), the Claude Go SDK's server-side beta parameter `Fallbacks` applies. These are the only platforms for which it is documented.
- Anywhere else, the application registers client-side middleware, `betafallback.BetaRefusalFallbackMiddleware` from `lib/betafallback`. Alongside a `bedrock.With...` or `vertex.With...` option, it works only if passed to `anthropic.NewClient` before that option.